**Question:** We run Claude Desktop on 3P through an LLM gateway and might switch providers. Which logins keep working when the Code session runs on an SSH host?

**Answer:** For SSH remote sessions in Claude Desktop on third-party (3P), version 1.40609.0 or later, a credential helper works on a remote host with every provider. For these four providers, the other working kinds are:

- LLM gateway: static API key, single sign-on
- Claude API: static API key, Sign in with Claude Console
- Microsoft Foundry: API key, in-app Entra ID sign-in
- Amazon Bedrock Mantle: bearer token

Amazon Bedrock, Claude Platform on AWS and the Google Cloud providers refuse some credential kinds. When the configured credential is a refused kind, the session fails at session start unless a launcher starts Claude Code.